A tabletop role-playing tool has one agent per non-player character inside a single session. The game master asks a question, the developer's viewer is watching the innkeeper with live text switched on, and nothing types out. The option is spelled correctly, yet the answer came from a different character.

In Claude Managed Agents, event deltas (beta, header `managed-agents-2026-04-01`) preview only the session thread that the connection is reading. A connection that passed `event_deltas[]` still shows no `event_start` or `event_delta` if the turn never touched that thread. The session-level stream previews just the primary thread, and child threads' previews are never cross-posted to it.

To find the thread that ran, list them with `GET /v1/sessions/{session_id}/threads`, or with the Python SDK:

```python
for thread in client.beta.sessions.threads.list(session.id):
    print(thread.id, thread.parent_thread_id)
```

A null `parent_thread_id` marks the primary thread. The viewer then opens the right thread's stream with `event_deltas=["agent.message"]`.